The account ID in the site safety check logs that Anthropic retains is empty for the built-in browser in Claude Desktop on third-party (3P), with one exception: organizations that use the Enterprise Admin Console. The reason is that only a console-managed app sends the check as a signed-in user. The check itself compares public website addresses with Anthropic's site safety list.